Librarians reported something odd the week their catalog-cleanup agent moved from Claude Fable 5 to Claude Fable 5.1. A run merged duplicates, fixed subject headings and relabeled a series, yet the closing message mentioned only the relabeling, after several wordless minutes.

This matches a known difference between the models. By default, Claude Fable 5.1 writes fewer user-facing updates during long tool-calling turns than Claude Fable 5 does. Higher effort (the setting that trades off intelligence, latency and cost) and longer tool chains make the difference more pronounced. Three steps address it, in order. Confirm that the client receives progress updates, since they are empty under the default `thinking.display` of `"omitted"`. Remove any prompt lines that suppress narration. If more text is still wanted, add a short system prompt line asking for updates and a recap of the whole task.